A regulatory associate has been asked to set the deadline for making a trial's findings public on the government registry and to list what her team must prepare. The clinical-trial-protocol skill in Anthropic's life-sciences repository addresses this in its publication and data sharing section. According to the skill, results are posted on ClinicalTrials.gov per 42 CFR Part 11, if applicable, within 1 year of the primary completion date. The posting includes four kinds of content: participant flow, baseline characteristics, primary and secondary outcome measures, and adverse events. Because the skill attaches the condition "if applicable," she first checks whether the rule covers her trial. If it does, she counts one year from the primary completion date and gathers those four items before then.